**What `claude_code.safety_event` leaves out**

`claude_code.safety_event`, sent over OpenTelemetry by Claude Code v2.1.307 through v2.1.311 and discontinued in v2.1.312, has its own attributes that hold no command text, file paths, host names, or MCP server and tool names. The record still carries the standard attributes every event has, which can include `workspace.host_paths` and the repository attributes. To see the command or MCP tool behind an event, set this variable:

```bash
export OTEL_LOG_TOOL_DETAILS=1
```

Then read `tool_parameters` on the `tool_decision` event with the same `tool_use_id`.